**Connections on the Tools and access tab**

**Connections** is a list on the **Tools and access** tab of a channel's Configure page in Claude Tag. It shows the services Claude can reach from that Slack channel, and the tab also displays any allowed domains. Both lists are view-only on the Configure page: you can read them there, but that page offers no way to change them.